An entry of `"type": "github_repository"` in the `resources` array of `POST /v1/sessions` mounts a GitHub repo for a Claude Managed Agents session (beta `managed-agents-2026-04-01`), so the agent can work on its code. Besides `type`, the entry gives four values: `url` for the repo, `mount_path` for where it is mounted, `authorization_token` for the token, and `checkout` for the branch.

```json
"resources": [
  {
    "type": "github_repository",
    "url": "https://github.com/owner/repo",
    "mount_path": "/workspace/repo",
    "authorization_token": "ghp_...",
    "checkout": { "type": "branch", "name": "feature-branch" }
  }
]
```